Literature reviews at a university research office are drafted by a Python tool that sends dozens of full papers to Claude in one Messages API request. Its author is moving it from Claude Opus 4.1 to Claude Opus 5.6 and wants to detect any review that ends early because no room was left.

The response's stop reason reports this. Claude Opus 5.6 accepts a request whenever the input fits the context window. If the response then fills the window, it stops with `model_context_window_exceeded`. The call succeeds, so only a check on `stop_reason` reveals the cut-off:

```python
response = client.messages.create(...)

if response.stop_reason == "model_context_window_exceeded":
    # Handle context window limit appropriately
    pass
```

Code carried over from Claude Opus 4.1 needs this branch added. The research tool uses it to mark a review as incomplete instead of filing it as finished.